A learning-and-development specialist pulled a month of usage and found that one trainer's session total differed slightly from the trainer's own tally, while some team-level rows had empty cells.

Both results are expected from List User Activity (`GET /v1/organizations/analytics/users`, for Claude Enterprise organizations with a `read:analytics` key). The `chat_cowork_unified_metrics` object covers activity with Chat and Cowork unified (Cowork's features inside claude.ai chat) turned on. When a request spans a date range, these distinct counts are approximate, with typical error under 2%: `chat.distinct_files_uploaded_count`, `chat.distinct_projects_used_count`, `chat.distinct_skills_used_count`, `sessions.distinct_connectors_used_count`, `sessions.distinct_plugins_used_count`, `sessions.distinct_session_count`, `sessions.distinct_skills_used_count` and `sessions.sessions_with_file_edits_count`. On aggregated rows where a distinct count cannot be computed, they are null. She should mark the monthly figures as approximate and show nulls as unavailable.